# How to list the workspaces where a federation rule is enabled (Claude API)

The Claude API endpoint List Federation Rule Workspaces tells you which workspaces have a particular federation rule enabled. It is a `GET` request to `/v1/organizations/federation_rules/{federation_rule_id}/workspaces`.

**Step 1. Get the right credential.** The call needs an OAuth access token that carries the `org:admin` scope. One way to obtain such a token is to log in with that scope:

```bash
ant auth login --scope org:admin
```

The other way is to obtain the token from a workload identity federation rule.

**Step 2. Identify the rule.** The URL has a single path parameter, `federation_rule_id`, a string holding the ID of the federation rule you are asking about. In the command below it comes from the shell variable `FEDERATION_RULE_ID`.

**Step 3. Send the request.**

```bash
curl https://api.anthropic.com/v1/organizations/federation_rules/$FEDERATION_RULE_ID/workspaces \
    -H 'anthropic-version: 2026-10-21' \
    -H "Authorization: Bearer $ANTHROPIC_API_KEY"
```

Two details of this command deserve attention. First, the variable is named `ANTHROPIC_API_KEY`, but the value placed in it has to be the `org:admin` OAuth access token from Step 1, because this endpoint does not accept Admin API keys. Second, the `anthropic-version` header is an optional string. The command above sets it to `2026-10-21`.

**Step 4. Read the result.** A successful call returns status 200 with a `data` array listing the workspaces in which the rule has been explicitly enabled.